Where a fact came from has to survive the move from a regulatory diff to a proposed policy redraft. Four source tags pass through intact: `[user provided]`, `[model knowledge — verify]`, `[web search — verify]` and `[Federal Register]`. In addition, a citation, requirement, threshold or effective date taken from model knowledge or an unverified source is flagged with `[verify]` right in the redlined text, since flagging it only in the change summary is not enough. Both requirements belong to `/regulatory-legal:policy-redraft`, a skill in Anthropic's claude-for-legal repository.